Conversation content, meaning prompts, responses, files, and tool outputs, has a single destination when Claude Desktop runs against an organization's own provider: the configured inference endpoint, whose handling of it varies by provider. Storage stays on the user's machine. Enabling SSH remote sessions adds a remote host, where Claude Code runs those sessions. The host gets the same content, keeps it, and passes it to the endpoint. This data path belongs to the deployment mode called Claude Desktop on third-party (3P).